Cheap clicks usually signal cheap attention, so they say little about a campaign that has zero conversion tracking. Nobody can tell what such a campaign produced, and ranking it by clicks shifts budget on the strength of an empty verdict. The recommended handling is to withhold judgment, add a conversion event and allow 30 days. Anthropic's Small Business plugin sets this out in the ad-manager skill, using a sample Brand Awareness campaign with USD 400 spent and 2,400 clicks.